**`build_options()` in the guided demo**

The function `build_options()`, defined in `01-guided-demo/agent.py`, is the teaching centerpiece of the Python Claude Agent SDK workshop in `anthropics/agent-sdk-workshop`. It is divided into blocks, and each block shows exactly which field of `ClaudeAgentOptions` gets populated when a given capability is enabled. The stated goal is that an attendee reads the function from top to bottom and comes away knowing the full API surface.